The rehearsal went well, and now a presenter needs a clean slate before the audience arrives: no leftover generated app, no half-finished tickets, no stale preview page. She is running the long-horizon coding agent from the archived anthropics/riv2025-long-horizon-coding-agent-demo repository, which builds web applications from GitHub issues.

One command resets everything:

```bash
make reset
```

It deletes the `agent-runtime` branch, the output target for the current build, both locally and on the remote. It deletes all open `agent-building` issues and three SSM parameters: `/claude-code/current-issue`, `/claude-code/session-id` and `/claude-code/infra/deploy-state`. It also empties the S3 buckets and invalidates the CloudFront caches.

Because the remote copy of the branch goes too, the Developer Onboarding Guide warns against keeping anything of value on `agent-runtime`.